A developer running a recipe website finds that a search for "quick weeknight dinner" misses a page titled "20-minute pasta for busy evenings," because her keyword index only matches shared words. She has started maintaining a synonym list by hand, and it grows every week.

Text embeddings address this problem. An embedding is a numerical representation of text that lets you measure semantic similarity, meaning how close two passages are in what they say. Search is one task that embeddings serve; recommendations and anomaly detection are others, so the same technique could also suggest related recipes.

Anthropic does not offer its own embedding model, and its embeddings guide covers Voyage AI by MongoDB. With the `voyageai` Python package and `VOYAGE_API_KEY` set, she can turn her recipe text into vectors:

```python
import voyageai

vo = voyageai.Client()
texts = ["20-minute pasta for busy evenings", "Slow-roasted Sunday lamb"]
result = vo.embed(texts, model="voyage-4", input_type="document")
print(result.embeddings[0])
```